**Bufo: an example character pack for claude-desktop-buddy**

Anthropic's claude-desktop-buddy GitHub repository contains firmware for an example desk pet that runs on an ESP32 board. The pet connects over BLE (Bluetooth Low Energy) to Claude for macOS and Windows, sleeps when nothing is happening, wakes when sessions start, and lets its owner approve or deny permission prompts from the device. A character pack supplies the animations the pet shows on its display, and the repository includes one example in the `characters/bufo` folder: a frog named Bufo.

The bufo README gives the character a short history. By its account, Bufo started out as a custom emoji set known as the "bufo pack", which spread through the workspaces of tech companies in the late 2010s and never left. The README says he has a reaction face for every situation and is, "by all accounts, just trying his best."

As a pack, bufo is made of fifteen GIFs plus a manifest. The manifest is the file that maps those GIFs to the desk pet's seven states, so each state has animation to play. The GIFs are not spread evenly across the states. Idle alone has nine variants, and the reason is what the home screen looks like over time: with nine clips available, the screen rotates through different blinks and glances, where a single idle clip would simply loop.